Building the request object separately from the call is possible in typed code for the Claude API, because the Anthropic TypeScript SDK ships definitions for every request parameter and every response field. Hovering over a method, parameter or field in most modern editors brings up its docstring. Annotate the request with `Anthropic.MessageCreateParams` and the response with `Anthropic.Message`:

```typescript
const client = new Anthropic();

const params: Anthropic.MessageCreateParams = {
  model: "claude-opus-5-6",
  max_tokens: 1024,
  messages: [{ role: "user", content: "Explain closures briefly." }]
};

const message: Anthropic.Message = await client.messages.create(params);
```